**Q: Couldn't I simplify the Claude Cookbook RAG example by sending Claude only the single best-matching chunk?**

That would leave out material some of the test questions need. The evaluation dataset in the Claude Cookbook's retrieval augmented generation (RAG) guide, published July 2, 2024, is described as relatively challenging: some questions can be answered correctly only by synthesizing information from more than one chunk (a chunk being the content under one subheading). The RAG system therefore has to be able to load several chunks at a time.

One sample asks how to create multiple test cases in the Anthropic Evaluation tool, and it lists two correct chunks from two different pages. The guide's basic Python pipeline retrieves up to three:

```python
results = db.search(query, k=3)
```

Here `db` is the guide's in-memory vector database.